**If I run Anthropic's example ticket routing prompt on the Claude API, what should the reply look like?**

Two tagged parts, in a set order. Claude is asked to write a one-sentence summary of the customer's request inside `<summary>` tags, and then to give the intent, which is the category label, inside `<intent>` tags. The prompt's own worked example shows the shape:

```
<summary>The user seeks information in order to leave positive feedback.</summary>
<intent>Support, Feedback, Complaint</intent>
```

The last lines of the prompt repeat the rule: the summary always goes ahead of the intent, each sits in its own tags, and "Return only the summary and the intent." An introduction or closing remark is therefore outside the requested format.